**I added `organization_ids[]` to my Compliance API Activity Feed query to see one org's logins, and they aren't coming back. Shouldn't that filter just narrow things to that org?**

The filter also excludes a class of entries. Some activities belong to an account and are not tied to an organization, so their `organization_id` is `null`. A request that filters by `organization_ids[]` does not return activities that belong to an account.

For one organization's sign-ins and sign-outs, change the credential: call the Activity Feed with a key restricted to that organization. That is the supported way to read those events per organization.